**Questions and Answers: The Tools in the Ample Computer Plugin**

*What is Ample Computer?*
It is a plugin in the Claude marketplace that provides website and app hosting run by Claude. Its page lists tools whose names begin with `ample_`.

*Which tools concern the apps themselves?*
Four have the app prefix: `ample_app_delete`, `ample_app_get`, `ample_app_list` and `ample_app_rename`. They accompany Claude's ability to list, check, rename and delete a user's apps. The plugin also includes `ample_deploy` and `ample_execution_get`.

*Where do an app's images and uploads go?*
Claude can create storage buckets, which hold images, uploads and other files, and it can share files with a public link. The bucket tools are `ample_bucket_create`, `ample_bucket_put`, `ample_bucket_publish`, `ample_bucket_get`, `ample_bucket_list`, `ample_bucket_credentials` and `ample_bucket_delete`.

*Can a hosted app send email?*
On paid plans, yes. Claude can send email from the app's own address, for example hello@yourapp.ample.run. The related tools are `ample_email_enable`, `ample_email_disable`, `ample_email_send`, `ample_email_preview`, `ample_email_template`, `ample_email_status` and `ample_email_get`.

*Does Anthropic verify that these tools work?*
No. The plugin page carries this warning: "Only use plugins from developers you trust. Anthropic does not control which tools developers make available and cannot verify that they will work as intended or that they won't change." The warning covers which tools are offered, whether they behave as intended and whether they stay the same over time.